A backend that needs live audio or transcripts from Zoom Contact Center Voice can obtain them through Zoom Realtime Media Streams, known as RTMS. Coverage of those audio and transcript scenarios arrived with the protocol changes of March 2026. The claim comes from zoom-rtms, a reference skill for live Zoom media pipelines that ships in the partner-built Zoom plugin inside anthropics/knowledge-work-plugins on GitHub, where the item is titled "Zoom Contact Center Voice support".